**Which certificate authorities a runner has to trust**

An operator listing the certificate authorities (CAs) for a Claude Code self-hosted runner might start with a private CA that git needs, such as the one a TLS-inspecting proxy signs with. One deployment adds another entry to that list. The runner must trust the proxy's own CAs too whenever it runs behind a self-hosted Agent Proxy. Team and Enterprise plans have self-hosted environments in public beta.